A data scientist notices that an agent's reorder advice describes its confidence in words when a figure was wanted. Cycle 3 of Anthropic's StockPilot workshop (Code with Claude 2026) traces that failure. He runs F2, the promo reorder with a forecast, which the original agent is expected to fail with "confidence stated qualitatively", and looks for the confidence. Then he asks Claude Code, "Where does the number get lost?" The suggested change in `agents/starter/agent.py` is to enable the `forecasting` skill (instructions read on demand) and drop the `forecast_demand` tool. One decision remains his: how, or whether, a second agent gets involved. After redeploying he verifies with two tasks, F2 and the 14-day forecast task R7:

```bash
uv run deploy starter
uv run evals --agent starter --task F2,R7
```